**Code review: a TypeScript `SessionStore` adapter for the Claude Agent SDK**

The submitted adapter mirrors Claude Agent SDK session transcripts into an in-memory map. It implements only the two required methods, `append` and `load`.

```typescript
const data = new Map<string, SessionStoreEntry[]>();
const id = (k: SessionKey) =>
  JSON.stringify([k.projectKey, k.sessionId, k.subpath ?? null]);

const store: SessionStore = {
  async append(key, entries) {
    data.set(id(key), [...(data.get(id(key)) ?? []), ...entries]);
  },
  async load(key) {
    return data.get(id(key)) ?? null;
  },
};
```

**Comment 1: `append` can store duplicates.** The SDK retries a rejected batch, and the retry can deliver entries that were already written. Skip an entry whose `uuid` is already stored, and always keep entries that lack a `uuid`:

```typescript
async append(key, entries) {
  const stored = data.get(id(key)) ?? [];
  const seen = new Set(stored.map((e) => e.uuid));
  for (const entry of entries) {
    if (entry.uuid && seen.has(entry.uuid)) continue;
    stored.push(entry);
    seen.add(entry.uuid);
  }
  data.set(id(key), stored);
}
```

**Comment 2: including `subpath` in the key is correct.** The SDK mirrors subagent transcripts under `subpath: "subagents/agent-<id>"`, so this field is what separates them from the main transcript.

**Comment 3: add the optional `listSubkeys` method.** It takes `{ projectKey, sessionId }` and returns `Promise<string[]>`. Three operations involve it. `listSubagents({ sessionStore })` requires it. Resume calls it to restore subagent files, and without it only the main transcript is materialized. `getSubagentMessages({ sessionStore })` is the tolerant case: it uses `listSubkeys` when available and falls back to the direct subpath when the method is undefined.